**New to Claude Enterprise admin work. I want everyone in our design group to share the same spend limit default. Which Spend Limits API endpoint does that?**

None of them. The Spend Limits API can write only per-user overrides, meaning a limit set for one individual member with `POST /v1/organizations/spend_limits`. Group defaults can't be set through it, and neither can seat-tier or organization-level defaults. All three are configured in claude.ai Organization settings, so set the design group's default there.

The API still helps afterward. `GET /v1/organizations/spend_limits/effective` reads each member's effective spend limit, and you can give an individual their own override when the inherited default doesn't fit. Reads need an Enterprise Admin API key with `read:spend_limits`, and writes need `write:spend_limits`.